A judicial clerk started bar prep late and has three weeks left. She knows she cannot cover everything and needs to decide what gets her limited time.

Because her exam is less than four weeks out, the study-plan skill in the Law Student plugin of Anthropic's claude-for-legal repository uses cram mode. It tells Claude to state the tradeoff: "You're less than four weeks out. This is cram mode — the plan prioritizes high-yield topics over full coverage. You will leave gaps. That's the tradeoff at this point." The plan then applies 80/20 prioritization. The MBE subjects that the skill says historically appear most, namely Civ Pro, Evidence, Con Law and Contracts, get the largest share of time, and narrower subjects get minimum viable coverage. The skill cautions that historical frequency does not predict the exam, so high-yield does not mean guaranteed to be tested.